**Q: A user just finished Slack's OAuth flow in my Go app. How do I hand the access token to Managed Agents so sessions can reach Slack's MCP server?**

Store it as a credential inside a vault, which is where Claude Managed Agents keeps MCP server credentials. Call `client.Beta.Vaults.Credentials.New` with the vault ID as the positional argument and choose the `OfMCPOAuth` variant of the auth union:

```go
credential, err := client.Beta.Vaults.Credentials.New(ctx, vault.ID, anthropic.BetaVaultCredentialNewParams{
    DisplayName: anthropic.String("Alice's Slack"),
    Auth: anthropic.BetaVaultCredentialNewParamsAuthUnion{
        OfMCPOAuth: &anthropic.BetaManagedAgentsMCPOAuthCreateParams{
            MCPServerURL: "https://mcp.slack.com/mcp",
            AccessToken:  "xoxp-...",
            ExpiresAt:    anthropic.Time(time.Date(2026, time.April, 15, 0, 0, 0, 0, time.UTC)),
            Refresh:      refresh, // anthropic.BetaManagedAgentsMCPOAuthRefreshParams
        },
    },
})
```

`MCPServerURL` names the server the token is for. `ExpiresAt` takes a `time.Time` wrapped in `anthropic.Time`, and `Refresh` carries the token-refresh settings. The credential's `DisplayName` uses `anthropic.String`.